A nonprofit hosts ordinary Zoom meetings, public webinars and sessions in its own Video SDK app. Its volunteer programmer wants one Python service to follow all three and let go of each connection when it ends. The Python RTMS example in the partner-built Zoom plugin's SDK quickstart (anthropics/knowledge-work-plugins) does this; RTMS streams media from those products to an app. Clients live in a dict keyed by the payload's `rtms_stream_id`. On any stop event the handler calls `leave()` and deletes the entry:

```python
RTMS_STOP_EVENTS = ['meeting.rtms_stopped', 'webinar.rtms_stopped', 'session.rtms_stopped']

clients = {}

@rtms.onWebhookEvent
def handle_webhook(webhook):
    event = webhook.get('event')
    payload = webhook.get('payload', {})
    stream_id = payload.get('rtms_stream_id')

    if event in RTMS_STOP_EVENTS:
        if stream_id in clients:
            clients[stream_id].leave()
            del clients[stream_id]
        return
```

Joining needs no separate branches, because `client.join(payload)` accepts both `meeting_uuid` (meetings and webinars) and `session_id` (Video SDK) transparently.